Monthly spend limits for individual users are supported in exactly one workspace on Claude Platform; the default workspace and the workspaces you create don't have them. The traffic in that one workspace is also rate-limited separately, and admins can cap its share of the organization's limits under Rate limits in the Claude Console. The workspace in question is the Claude Code workspace.